To observe all the threads of a multiagent session in Claude Managed Agents, attaching a terminal with the `ant` CLI is not enough. That view is limited to the primary thread, where coordinator-subagent messages do appear but the other threads are not followed. Full thread coverage comes from the Console's session viewer served locally in a browser, which is started by adding `--web` to `ant beta:sessions connect <session-id>`.